Embedding Zoom meetings in a React Native app involves two kinds of work, and the Zoom plugin for Claude assigns a skill to each. Wrapper APIs and platform setup are handled first, by the `meeting-sdk/react-native` skill. Backend token handling, meaning the SDK JWT and the ZAK, follows through the `zoom-oauth` skill. This ordered pair is the skill chain of the plugin's React Native Meeting Embed use case in anthropics/knowledge-work-plugins.